**I spend half my morning clicking around Calendly's settings and sending people links. How much of that could I do just by talking to Claude?**

Calendly's listing in the Claude marketplace names four scheduling tasks that you can do "through simple conversations" with Claude. You can create and update Event Types, share scheduling links, adjust availability and book meetings. Tools with matching names appear on the same listing, such as `event_types-update_event_type`, `scheduling_links-create_single_use_scheduling_link` and `event_types-update_event_type_availability_schedule`. Sending links and changing your availability or Event Types are therefore both within what the listing describes for Calendly in Claude.